A perfume boutique's copywriter wants to skim the scent descriptions from last night's bulk Claude run before they go on the site. The developer dumped the raw output to the terminal, and the sentences are buried in nested objects.

Results from the Message Batches API on Claude Platform need two checks before the text is reached. The request's outcome, `result.result.type`, must be `"succeeded"`. The reply in `result.result.message.content` is then a list of content blocks, and those with `type` equal to `"text"` hold the words. In the TypeScript SDK:

```typescript
for await (const result of await client.messages.batches.results(messageBatch.id)) {
  if (result.result.type === "succeeded") {
    for (const block of result.result.message.content) {
      if (block.type === "text") console.log(block.text);
    }
  }
}
```

The call to `results` is awaited, and its value is iterated with `for await`. This loop skips `"errored"`, `"canceled"` and `"expired"` results, which need their own handling.